**Teardown: normal end, cancellation and kill**

Teardown is the cleanup that `EnvironmentWorker`, the Python, TypeScript or Go SDK worker for self-hosted Claude Managed Agents, runs on a session's memory stores. Its extent depends on how the session stops:

- At a normal session end, the worker does a final sync, flushes pending uploads for up to 30 s, and removes the store directories.
- When cancelled mid-session, it skips the final sync, yet still uploads changed files and removes the directories.
- When killed, it runs no teardown at all.